**How to act on `pattern=unknown`**

`unknown`, alongside kind `blocks_removed` or `blocks_replaced`, is the Claude API's label for a shortened history that it does not name more specifically, or for several edits made at once. It appears in preserved thinking diagnoses, which explain why the conversation before a replayed `thinking` block no longer matches. Compare the two requests to see which messages were removed or replaced, then apply the fix for history truncation or compaction, such as server-side compaction or context editing.